A hook callback in the Python Agent SDK (`claude-agent-sdk`) finds out which kind of input it holds by reading `hook_event_name`. That field discriminates among per-event types such as `PreToolUseHookInput`, `PostToolUseHookInput`, `UserPromptSubmitHookInput` and `PermissionRequestHookInput`. The union of these types, used for the callback's first parameter, is `HookInput`.

```python
async def my_hook(
    input: HookInput, tool_use_id: str | None, context: HookContext
) -> HookJSONOutput:
    if input["hook_event_name"] == "PreToolUse":
        print(input["tool_name"])  # PreToolUseHookInput
    ...
```